**Waiting time counts toward a Job's deadline**

Time that a Kubernetes Job spends in `Pending` is included in its deadline, and a Job ends up `Pending` when it goes beyond the available GPU quota. Anyone running binder design steps as cluster Jobs should therefore know the quota figure. This warning appears in the cluster README for Binder Gauntlet, the miniprotein binder plugin in anthropics/life-sciences, as part of its Kubernetes checklist for Route B.